The monthly report is due, and Tomasz, who handles fundraising for an animal shelter, has to tell the board which of the website's newsletter prompts and volunteer sign-up forms are doing best. The shelter built all of them in Poptin, some as popups and some embedded in pages.

The skill for this question is `analyze-poptin-popups-and-forms`, one of two skills in the Pop Ups & Forms - Poptin plugin in the Claude marketplace. It reviews Poptin popup and embedded form performance and rankings, so it covers both types that Tomasz has. It works using the connected Poptin account, which means the shelter's account is the one that needs to be connected. With that in place, Tomasz can ask Claude how the popups and forms rank and take the results to the board.